Zocks has a listing in the Claude marketplace at claude.com/marketplace/plugins/zocks. Its tagline reads "Analyze client conversations, patterns, and insights." The clients in question are those of financial advisors, since Zocks links Claude to the client data that advisors depend on. An "Add to Claude" link on the listing is the way to add Zocks to Claude, and it opens in a new tab.